# Four Diagnostic Events in the Zoom Video SDK for Web, Compared

The Zoom Video SDK for Web reports on permissions, network quality and media statistics through separate events. The Zoom plugin's event-handling guide, kept in the `anthropics/knowledge-work-plugins` repository, shows a handler for each.

| Event | Payload fields | What it reports |
|---|---|---|
| `device-permission-change` | `name`, `state` | A microphone or camera permission changed |
| `network-quality-change` | `userId`, `type`, `level` | Network quality changed |
| `video-statistic-data-change` | `data`, `type` | Video statistics |
| `audio-statistic-data-change` | `data`, `type` | Audio statistics |

**Fixed values.** For `device-permission-change`, `name` is `'microphone'` or `'camera'`, and `state` is `'granted'`, `'denied'` or `'prompt'`. For `network-quality-change`, `type` is `'uplink'` or `'downlink'`, and `level` runs from 0 to 5, where 0 means unknown, 1 means bad and 5 means excellent. The guide's handler calls `showNetworkWarning(userId, type)` when `level <= 2`.

**Measurements.** Both statistics events place their figures inside `data`, and both include `bitrate` and `avg_loss`, the field that holds packet loss. They differ in the remaining fields. Video data adds `fps`, `width` and `height`, while audio data adds `jitter`. On the video event, `data.encoding` gives the direction, being `true` for video that is sent and `false` for video that is received.

```javascript
client.on('video-statistic-data-change', (payload) => {
  const { data, type } = payload;
  console.log('Video stats:', {
    fps: data.fps,
    resolution: `${data.width}x${data.height}`,
    bitrate: data.bitrate,
    packetLoss: data.avg_loss,
  });
});

client.on('audio-statistic-data-change', (payload) => {
  const { data, type } = payload;
  console.log('Audio stats:', {
    bitrate: data.bitrate,
    packetLoss: data.avg_loss,
    jitter: data.jitter,
  });
});
```